**Retrying after a failed memory precondition**

Retrying a conditional request in the beta Memories API for Claude Managed Agents memory stores starts with an extra read. The caller should first use Retrieve a Memory to learn what the memory now contains and what its `content_sha256` is, and only then send the request again. The read is needed because the memory's present state is absent from the error reporting the failed precondition, `memory_precondition_failed_error`.